Instances of hardcoded hex in colors, arbitrary values in spacing, and custom fonts or sizes in typography are counted and listed next to the number of tokens defined in each category; that comparison is called token coverage. Rating every component on its states, variants and docs, with a score out of 10, is called component completeness. Both tables are part of the audit report defined by the design-system skill in Anthropic's Design plugin.